Wanting to quiet the reviews on his pull request, Marcus typed `@claude review stpo` and was surprised when a new review began.

Code Review, the managed service in which Claude reviews GitHub pull requests, reads comment commands by a simple rule. The whole command must sit on one line at the start of the comment. If `always` or `stop` is misspelled or placed on a later line, Claude reads the comment as a plain `@claude review` and starts a single review, which explains what Marcus saw.

Capitalization doesn't matter, and other text can follow the command, so this comment works:

```text
@claude review stop
Only formatting commits remain on this branch.
```

Marcus must post the corrected command as a new top-level comment, since editing the earlier one doesn't count.